With a release due in the afternoon, a QA analyst only has time for a quick security check of one directory. She worries that results from a fast pass will be less trustworthy than those from a long one.

A scan by the Claude Security plugin for Claude Code sizes itself to its target. A narrow scope gets a pass proportionate to it, verified to the same standard. A thorough scan covers more ground, but every finding that a quick scan does report has cleared the same verification bar. What she gives up by going fast is coverage.

If she points the scan at a target with nothing in it, the plugin does not scan it at all. The run says that there is nothing to scan.